A developer at a bicycle parts shop runs a small search index over fitting guides. Her Go service pastes the top matches into the prompt as one long string and asks Claude to "mention where each answer came from." She then has to pick those mentions out of free-form prose.

The Claude API has a content block made for this job: `search_result`. It carries text that the developer retrieved herself, and it is the way to do retrieval-augmented generation (RAG) with citations. RAG means that the application finds relevant passages first and hands them to the model alongside the question.

Her index stays as it is. Each match becomes an `anthropic.SearchResultBlockParam` in the Go SDK, with a `Source`, a `Title`, the passage in `Content`, and `Citations` enabled. Cited text then arrives on the `Citations` field of each `TextBlock` in the response, separate from the prose.